**The precision and recall trade-off in RAG**

The precision and recall trade-off is the tension that often exists between retrieving only relevant chunks (precision) and retrieving all of the correct chunks (recall). According to the Claude Cookbook's retrieval augmented generation (RAG) guide, the optimal balance between the two depends on the specific use case. The guide adds that many RAG systems prioritize high recall, since large language models (LLMs) can filter out less relevant information while generating an answer.